An open-source maintainer commits custom hints for Claude Code's spinner to his repository's `.claude/settings.json`, with a branded prefix and an instruction to hide the stock hints. Contributors see his simple one-line hints, but the prefix and the hiding have no effect.

The cause is the scope of `spinnerTipsOverride`. The key may go in any settings file, yet Claude Code honors tip objects, `tipsFile`, `label`, and `excludeDefault` only from user settings, the `--settings` flag, and managed settings. From project and local settings it reads plain string tips only. A project file should therefore look like this:

```json
{
  "spinnerTipsOverride": {
    "tips": ["Run the linter before committing"]
  }
}
```

Tip objects, `tipsFile`, `label`, and the rule limiting project and local settings to plain strings require Claude Code v2.1.247 or later.